An IT administrator pushes a new Claude Code policy to the company's laptops and checks the change logs that developers' sessions write. Nothing appears, although the policy is clearly in force.

Those logs come from `ConfigChange` hooks, handlers that Claude Code runs when a configuration file changes during a session. Several delivery routes bypass them. Claude Code doesn't run the hooks when server-managed settings arrive or refresh. Updates to macOS managed preferences or to Windows registry policy also take effect without them. On WSL with `wslInheritsWindowsSettings`, a changed Windows-side managed settings file skips the hooks too, because Claude Code picks it up on its policy poll.

An empty log therefore doesn't mean the rollout failed. Outside that WSL case, the hooks do fire, with the source `policy_settings`, when `managed-settings.json` or a file in `managed-settings.d/` changes on the machine.